A graph theorist leaves a conjecture running overnight and worries that the system will give up halfway, prove some easy special case, and present that as the answer. The `/math-proof:siege` skill, part of the math-proof plugin in Anthropic's claude-plugins-official repository, addresses this in its plan brief, the instructions given to the judge sub-agent that directs each round. The judge keeps one headline claim, the goal, and is told not to swap it for a weaker one because it is proving hard. The single exception is coming back to a goal that was already proved earlier in the run. Partial progress is not lost: whatever was established toward a goal that was never reached is presented as it stands by the proof-writing steps, which produce the final `proof.md`.